**Process and Informational SEPs under SEP-2484**

Process SEPs and Informational SEPs are two types of Model Context Protocol (MCP) proposal that SEP-2484 (created 2026-03-27) exempts from its conformance test requirement. A Process SEP deals with governance, workflow or community structure. An Informational SEP offers guidelines and best practices that carry no normative force. Neither type has to have a conformance scenario merged into the conformance repository.